**The Standard Webhooks scheme on requests to an AI security server**

The Standard Webhooks specification defines how Anthropic signs the `POST` requests of Inference hooks, a feature available only to Claude Enterprise organizations. The receiver is the organization's AI security server, an HTTPS service that answers each governed request with an allow or deny verdict. Verification draws on three headers:

- `webhook-id` identifies the delivery.
- `webhook-timestamp` gives the time of signing.
- `webhook-signature` holds one or more signatures.

The server reads all three when it verifies a request.